Using a model with zero data retention (ZDR) ahead of a date that Anthropic set for it is possible: the Claude Platform vendor accepts the Platform Zero Data Retention terms. Any other covered models that the vendor uses need their traffic split between ZDR and 30-day retention workspaces first. For the model in question, on the path where end customers (the vendor's customers) apply to Anthropic for ZDR, the split is due by the later date Anthropic gave.